**The Agent Proxy refuses dangerous GitHub calls, so I can give it a broadly scoped token without worry, correct?**

That overstates the protection. The self-hosted Agent Proxy for Claude Code (public beta) refuses known github.com REST requests that use a saved credential to get a token or secret, delete a repository or organization, or grant lasting access. It attaches the saved credential to other github.com requests, and those include changes to settings, to branch protection and to webhooks. A broad token lets a session make such changes.

Grant the token only the minimum permissions the work requires. For any further policy, such as refusing webhook changes, use a request hook at the proxy.